Anthropic's article "Build responsive web layouts" (October 10, 2025) names one CSS Grid declaration as the most flexible choice for most card grids. It combines `repeat()`, `auto-fit` and `minmax()` with a 300px minimum, and the article says it delivers responsive behavior without media queries, the CSS rules that override styles at set viewport widths. The declaration is:

```css
grid-template-columns: repeat(auto-fit, minmax(300px, 1fr))
```